The **Standalone** tag in claude.ai's Design systems settings, like a design system missing from that list, means you cannot simply copy an artifact link for Claude Code's `/design-sync` command. The next step depends on ownership. An owner should check whether and how the design system can be moved from standalone Claude Design, which has closed, and then look for the link again. Anyone else should ask the owner for the link, or send them the move guide if it hasn't moved.